Quotes at a 3D-printing shop come from a C# assistant with a material-pricing tool. After a developer adds code to adjust the request mid-loop, breakpoints in the pricing tool are never hit, and no quote arrives.

The assistant uses the C# SDK's tool runner for the Claude API, which is in beta and ordinarily executes tools and appends each turn. Both `SetParams()` and `PushMessages()` flag the runner's state as modified. From that moment the runner does two things less for the current turn: it doesn't append the turn, and it doesn't run the turn's tool calls.

The missing work falls to your code. Execute the tool, then pass the assistant message and a tool result to `PushMessages()`; without them the conversation makes no forward progress. Modify state only when the stop reason is `tool_use`, and set `maxIterations` to bound the loop.